**Q: To show "N artifacts" in my UI, I've been using `artifacts.length` from the Artifact tool's list result. That's the only count available in the TypeScript Agent SDK, right?**

Not on Agent SDK v0.3.292 or later. From that version, a list result from the `Artifact` tool also reports `total`, the number of artifacts that match the listed scope, including the ones beyond `limit`. The length of `artifacts` only counts the rows that were returned.

One caveat applies. If `total_at_least` is set (its type is `true`), then `total` is just a lower bound and more artifacts may exist. In that case a label like "at least N" is the accurate one:

```typescript
const label = output.total_at_least
  ? `at least ${output.total}`
  : `${output.total}`;
```

Here `output` is the list branch of `ArtifactOutput`. Both `total` and `total_at_least` need v0.3.292 or later.